Nine hundred scanned parish registers are waiting at a genealogy site, and the team wants many agents to work through them in background phases. Their agents run on Amazon Bedrock, and the developer can't find a way to start such a job.

What the team is describing is a dynamic workflow in Claude Managed Agents (beta): a program the agent writes to run many agents in phases, which the server carries out as a workflow run. Workflow runs can't be started on Amazon Bedrock. There, the `multiagent` field accepts only the older `coordinator` type:

```python
multiagent={"type": "coordinator", "agents": [register_reader.id]}
```

A `coordinator` agent delegates just to the agents it lists and has no means of starting a run. Workflows belong to the `multiagent_20261001` type, used outside Bedrock with the `managed-agents-2026-04-01` beta header. On Bedrock, the lead agent can still hand registers to its listed reader agent.